**Q: Which of the AI Fluency 4Ds covers being responsible for my own AI use?**

That is Diligence. The 4D Framework for AI Fluency defines it as taking responsibility for how you use AI. It sits in the Delegation-Diligence loop, which guides higher-level decisions about when to use AI, alongside Delegation, the choice of what work humans do versus AI.

Keep it distinct from Discernment, the similar-sounding competency in the other loop. Discernment is about critically evaluating the AI's work, whereas Diligence is about your own responsibility as the person using it. Claude Academy's AI Fluency for K-12 Educators course teaches these together with the fourth competency, Description, which is communicating effectively with AI systems.